`channel`, `coordinator` and `auto-continuation` are three of the `kind` values in `SDKMessageOrigin`, the TypeScript Agent SDK type for a user-role message's `origin`.

```typescript
| { kind: "channel"; server: string }
| { kind: "coordinator" }
| { kind: "auto-continuation" }
```

`channel` marks a message arriving on a channel, and `server` is the name of the source MCP server. `coordinator` marks a message from a team coordinator in an agent team. `auto-continuation` marks a synthetic turn injected when the session continues without fresh user input, such as a command result that triggers a follow-up prompt.